Professionals polishing the dialogue and capturing the characters' nuances, with AI playing a role, is why one creator felt comfortable with the localization process at Orange, a manga startup that uses Claude. This creator was happy with the English versions and wanted translations into "not just English but as many languages as possible." The creator is the manga artist Yajima, quoted in Anthropic's case study.